A car-rental company's platform lead is writing an internal cheat sheet. Its teams use seven languages, and each keeps asking how to turn on two experimental Claude features in the same call.

With a Claude client SDK, each beta name is listed as its own item, and the SDK sends the `anthropic-beta` header. The syntax per language, with `feature1` and `feature2` standing for exact beta names:

| Language | Two betas |
| --- | --- |
| Go | `Betas: []anthropic.AnthropicBeta{"feature1", "feature2"}` |
| Java | `.addBeta("feature1").addBeta("feature2")` |
| Rust | `.betas(["feature1", "feature2"])` |
| C# | `Betas = ["feature1", "feature2"]` |
| PHP | `betas: ['feature1', 'feature2']` |
| TypeScript, Ruby | `betas: ["feature1", "feature2"]` |
| Python | `betas=["feature1", "feature2"]` |

Java chains one `.addBeta()` call per name, while the other languages pass a list. The sheet should also note that betas are experimental and may be deprecated or removed.